**Q: BPMN in the Lucid plugin for Claude: which diagram types, and when does that skill apply?**

The `lucid-diagram-bpmn` skill creates and edits Lucid BPMN 2.0 diagrams of four types: process, collaboration, choreography and conversation. It can work from a description or from an existing model. As for when it applies, the plugin's Claude marketplace listing says to use it when the user explicitly requests BPMN or invokes the skill. The same plugin has a separate skill, `lucid-create-flowchart`, for flowcharts and process maps that show process steps and decisions.